**`$CLAUDE_CODE_BRIDGE_SESSION_ID` (Claude Code v2.1.199 and later)**

`$CLAUDE_CODE_BRIDGE_SESSION_ID` is an environment variable that holds the Remote Control session ID. Claude Code sets it in v2.1.199 and later, while the local session has an active Remote Control connection. Because hook handlers run with Claude Code's environment, a command hook's script can read the ID from it.

```bash
echo "Remote Control session: $CLAUDE_CODE_BRIDGE_SESSION_ID"
```